# User-Type and Bot-Type Zoom Team Chat Integrations Compared

According to the Team Chat runbook of the partner-built Zoom plugin in anthropics/knowledge-work-plugins, a Team Chat integration is either user type or bot type. Confirming the type is the runbook's opening check, and it cautions that a wrong choice makes everything else fail.

| | User type | Bot type |
|---|---|---|
| API | Team Chat API | Chatbot API |
| Authentication | User OAuth | Client credentials |
| Endpoint | `/v2/chat/users/...` | `/v2/im/chat/messages` |

The split can extend to configuration. Where credentials are divided by mode, the runbook names two environment files, `project/team-chat-api/.env` and `project/chatbot-api/.env`, and tells developers to verify that the server really loads them at runtime. The root `.env` should not be assumed to be sufficient.

For the user demo, the runbook also describes a sign-in sequence handled inside the app in place of manual copying and pasting. A button in the UI has the backend build the authorize URL with a `state` value, and the browser goes to Zoom's consent page. The callback then validates `state` and exchanges the `code` on the server. The token is saved wherever the UI looks for it (a session, a database, or local storage for a demo), and the user returns to the user demo.

The type matters again after sign-in. In the runbook's decision tree, OAuth that succeeds while message sends fail points to wrong scopes or an app type mismatch. The neighboring entry covers a different symptom: a call that succeeds by curl but fails in the browser points to a blocked client or cached old JavaScript.